Ingrid is testing her company's Claude Code sign-in page, the one where developers type a short code. She wants to know what stops a script from guessing codes all day, or another website from submitting the form.

That page is the device-verification page of Claude apps gateway, served at `/device`. It enforces same-origin POST, so a submission must come from the gateway's own origin, and it applies a per-IP rate limit per RFC 8628 §5.1.

The code itself, called the `user_code`, is 8 characters drawn from a 20-character alphabet. That yields about 2.56×10¹⁰ combinations, and each code expires after 10 minutes. The per-IP limits on the device-grant endpoints are configurable through `rate_limits`. They apply only to the sign-in flow, so Ingrid shouldn't count them as a limit on inference requests.